**The Engineering plugin for Claude Cowork**

The Engineering plugin is a Claude Cowork plugin that streamlines engineering workflows. It covers five areas: standups, code review, architecture decisions, incident response, and technical documentation. The plugin can work together with the tools a team already uses, and it can also run standalone. Among the skills it ships with are `/incident-response` and `/standup`.